To leave an existing Claude Enterprise MCP tunnel install intact, work in a new directory and avoid its name, whose reuse can replace the running stack. Three cases call for a different name: the `mcp-tunnel` namespace already hosts a stack, you want another release name, or, with Argo CD, an Application or earlier install's namespace holds the name (except when reusing your files after a compromise). The replacement install name must contain `mcp-tunnel`, and it goes into each step and command for that install, namespace included.